**Where Claude Tag federated connections work**

Federated connections in Claude Tag, including authorization server connections, work only in agent sessions. An agent is Claude's identity in one Slack channel, so a thread in a channel where the connection applies is the place to use one. Personal sessions are excluded: they run under a person's own account, and a direct message with `@Claude` is one example. An admin verifying a newly connected authorization server should therefore start a new channel thread rather than message Claude directly.